A freelance developer, Hana, opens the Sentry triage quickstart from `anthropics/claude-quickstarts` in Claude Code, types "help me get this working", and wonders how the assistant will know the right field names for the configuration files. The quickstart's `CLAUDE.md` sets the order. When asked to set it up, get it working or debug it, Claude is told to invoke the `/claude-api` skill first. That skill loads the full Claude Managed Agents API reference: agents, sessions, environments, events, webhooks, deployments, vaults and memory stores. Claude is to treat the reference as the source of truth for any SDK call or resource file it edits, and the file says "Don't guess field names." Next, Claude is told to read `./skill.md` and walk Hana through its checklist in order.